**We got a limit increase while running Claude Sonnet 5.5. Does Claude Sonnet 5.6 benefit from it, and can we flip over immediately?**

The increase carries over, but an instant flip is risky. Claude Sonnet 5.6 and Claude Sonnet 5.5 are one rate limit group on the Claude API. They pool their requests per minute (RPM), input tokens per minute (ITPM) and output tokens per minute (OTPM), and that sharing includes any limit increase or workspace rate limit.

Ramp limits are different. A ramp limit caps how fast your token usage on a model can grow, and every model has its own, even inside a shared group. A sudden jump on Sonnet 5.6 can return 429 errors while you're under the pooled limits, so shift heavy traffic gradually.